**I figured Anthropic holds on to our prompts and just drops a backup in our bucket. Is that how EFS works on Claude Platform on AWS?**

Your bucket is not a backup of something Anthropic keeps. With Enterprise Frontier Safeguards (EFS, in beta) on Claude Platform on AWS, you bring your own storage and store your own data, and that storage operates under your own access policies and audit logging. Anthropic deletes prompts and responses promptly after the relevant response has been generated and they are written to your bucket.

The storage you provide covers three categories: Sealed Safety Data (prompts, responses, and model reasoning, encrypted in Anthropic's format), Transcripts (readable copies for your team), and Safety Correspondence (Safety Cases, Safety Notices, and your Safety Case Responses).